**Chat and Cowork unified and zero data retention**

Chat and Cowork unified, the Organization settings option that enables the new unified Claude experience on Team plans, can't be turned on by owners of organizations with zero data retention (ZDR). The unified experience, which brings chat and Cowork together, isn't available to these organizations, and this is a current limitation. Their members keep using chat and Cowork separately. The December 1, 2026 default-on date and the February 1, 2027 deprecation date don't apply to ZDR organizations.